`ReportFindings` is a Claude Code tool, typed in the TypeScript Agent SDK as `ReportFindingsInput`, that hands over code-review findings as a structured `findings` array. This lets Claude Code render the findings rather than print them as text. The array puts the most severe finding first, holds at most 32 entries per call, and is empty when no finding survived. The tool requires Claude Code v2.1.196 or later.